Before a trimming routine removes reasoning from a Claude API conversation, it should ask two questions about the target turn. Is this thinking block directly beside another, with nothing separating them? If so, the pair is checked as one unit and must go or stay together; a clean result from the `prefix_diff.py` diff script proves nothing here, since it has no test for the case. Does the turn hold a `tool_use` that no `tool_result` has answered yet? Then its thinking should be kept. Both limits apply to leaving out thinking under preserved thinking.